Client-side fallback lets the SDK retry a refused request on models the developer lists, and it is a beta feature of Claude Platform. Its supported models, grouped by family:

- Fable: `claude-fable-5-2`, `claude-fable-5-1`, `claude-fable-5`
- Mythos: `claude-mythos-5-2`, `claude-mythos-5-1`, `claude-mythos-5`
- Opus: `claude-opus-5-6`, `claude-opus-5-5`, `claude-opus-5`
- Sonnet: `claude-sonnet-5-6`, `claude-sonnet-5-5`
- Haiku: `claude-haiku-5-5`